One project at a sports league's media office cost far more in November than anyone expected, and the monthly total doesn't reveal whether the spend came in a burst around a match.

Daily rows would show it. The Usage and Cost Analytics API splits a report into days when `time_bucket_width` is `1d`. Reports by project or project tag are in beta, for Claude Enterprise organizations with access to project tags. With the Python SDK:

```python
import anthropic

client = anthropic.Anthropic()

rows = client.beta.organization.analytics.cost.list(
    starting_at="2026-11-01T00:00:00Z",
    ending_at="2026-12-01T00:00:00Z",
    group_by=["claude_project_id"],
    time_bucket_width="1d",
    limit=1000,
)
```

Java and PHP call the parameter `timeBucketWidth`, and C# and Go call it `TimeBucketWidth`. A daily report can span up to 31 days. Shorter buckets are subject to their own limits.